Every request in Mei's pipeline comes back fine, yet no work gets done on the catalog files that she keeps in S3. She is a backend developer for a furniture retailer and needs to learn where the failure is reported.

Her sessions, created under `/anthropic/v1/sessions` in Anthropic's beta API, have an `s3_mount` or `s3_object` resource. In such a session, Create Session with `initial_events` and Send Events do not wait for the sandbox, so they succeed even when it does not start. Problems are reported in `session.error` events, which cover a failed mount or copy, or a `working_directory` that cannot be created. These events can report other causes too, so her handler should not assume that list is complete. Mei can read the session's events here:

```http
GET /anthropic/v1/sessions/{session_id}/events
```